The ap-processor skill, part of Anthropic's small-business plugin, instructs Claude on vendor invoices that cover more than one job: "Do not spread evenly as a default." The skill's coding rules treat an even split, such as equal thirds across three jobs, as a fabricated allocation. They warn that it will show up later as a margin number nobody can explain.